**What can go wrong around the Claude Enterprise `sign_out` call? I want to know the failure cases before I run it for real.**

Three things deserve attention with `POST /v1/organizations/users/{user_id}/sign_out`, an Admin API endpoint in beta.

The first comes before the call. You get `user_id` from an email lookup, and that match tolerates variants of the same address. Read the returned member and make sure it's the person you mean to sign out.

Second is a 503. It isn't a reason to stop: send the request again, and keep doing so until the response is 200.

The third is a 400, which may carry `cannot_sign_out_primary_owner`. That is a separate case from the 503, pointing to someone you can't sign out, so keep it out of your resend loop.